A hobbyist developer working with Claude Code on a weekend project would like to talk to it through something that looks like a phone's message thread, served from his own machine and opened in a browser. He goes looking for a ready-made add-on instead of building a chat page from scratch.

The Claude plugin marketplace on claude.com lists one called Fakechat. Its listing describes it as a "Localhost iMessage-style web chat for Claude Code." Localhost means the chat runs on the developer's own computer, and iMessage-style describes the look of the conversation. The listing, found at https://claude.com/marketplace/plugins/fakechat, offers an install option and a link to view the plugin's source. He should expect a tool built for testing, since Fakechat is presented as a test surface.